The author of an interactive-fiction editor stores every co-writing session locally and prefers to shorten long histories in her own code before calling the Claude API. Her model runs the preserved-thinking check, under which rewriting earlier turns on the client invalidates the thinking blocks that follow. Two client-side routes remain valid. In the first, she replaces the history with one summary message that replays nothing earlier, and the story continues from that message. In the second, she prunes the bulky tool results and then drops every thinking block that comes after the pruned turn. That second route has a price: the reasoning held in those blocks is gone. If she is willing to let the platform do the trimming, server-side context editing or compaction does not count as an edit under the check.